**I saw that Claude prompt caching has a 1-hour option. Is a longer cache just strictly better than the default?**

No, because you pay more to write it. Prompt caching on the Claude API stores the repeated start of a request (the prefix) so that later requests can read it at a discount. The default lifetime is 5 minutes, and writing that cache costs 1.25x the input price. The 1-hour duration costs 2x the input price to write.

The write price also decides what a miss costs. On either duration, a request that misses the cache bills the entire prefix at the write price instead of the read price, so a miss at 1 hour costs 2x and a miss at 5 minutes costs 1.25x. The longer duration pays only when it prevents enough misses.